**Q: Our sandbox network rules block a certain site, yet an agent on self-hosted Claude Managed Agents just read a page from it with `web_fetch`. How did it get past the sandbox?**

The fetch never ran in the sandbox. Both web tools, `web_search` and `web_fetch`, run outside your sandboxes: your inference provider performs each search and each fetch. A sandbox's network rules therefore have no effect on them. To restrict which sites agents read, use the server's web tool settings. `web_tools.blocked_domains` blocks domains that you list, and `web_tools.allowed_domains` limits agents to listed domains and their subdomains. Choose one of the two, since they can't be combined, and apply the change.